A coding-education site lets each student ask a Claude agent to run and debug homework. The developer's prototype executes every student's job on one shared machine, and leftover files from one exercise keep turning up in the next. She wants each conversation to get a separate place to run.

Self-hosted sandboxes in Claude Managed Agents, in beta, support running one sandbox per session. A session is the unit of work that Anthropic places in the queue of a `self_hosted` environment, and its tool calls execute on your infrastructure.

There are three ways to launch those sandboxes:

- the Helm chart on Kubernetes
- a spawn script
- the SDK poller

If the site runs on Kubernetes, she should use the Helm chart. Otherwise she can choose between a spawn script and the SDK poller, giving each student's session its own sandbox.